One part can be subject to different quality clauses under different customer programs, which raises the question of what a supplier quote request should list. Folding the programs' clauses into a single merged set is ruled out, on the grounds that a merge fails both ways. Claude brings the variation into view instead. This handling is set by `supplier-quote-request`, the skill for supplier RFQ packages in the Claude for Manufacturing plugin.